Prompt evaluation is the step that tells you whether a Claude customer support chatbot is ready for production. It should be a systematic process, and it should assess the chatbot's performance with both quantitative and qualitative methods. Prompts frequently need rounds of testing and optimization first. A strong empirical evaluation, built on the success criteria you defined for the chatbot, gives you the basis for making those improvements.